**When an older Claude chat won't send or save files**

Many older conversations, and some others, lack the ability to exchange files with a connected app. The fix has two parts in order: bring the Claude app or Claude Code up to its newest version, and then open a fresh chat or session. Try this when file transfers with connectors, which is in beta, is not sending or saving.